**Storing engagement state in Zoom Contact Center integrations**

Short-lived state for each Zoom Contact Center engagement goes into a transient cache, held either in a backend session store or in frontend local storage. For long-running workflows and compliance logging, an integration can optionally add backend persistence. The partner-built Zoom plugin for Claude describes both kinds of storage as a single tier of its four-layer Contact Center architecture and calls that tier the Persistence Layer.